# Design note: surfacing MCP prompts in a client interface

**Context.** Our client connects to Model Context Protocol (MCP) servers under specification version 2026-07-28. Those servers expose prompts, which are templates of messages and instructions for a language model.

**Decision 1: the user starts a prompt.** MCP designs prompts to be user-controlled, meaning that a person can explicitly select one. Control here covers the choice of when to use a prompt. Authorship stays with the server, which defines the content, so our client fetches the text and does not write it.

**Decision 2: slash commands.** Prompts are typically invoked through user-initiated commands, and slash commands are the specification's example. This is our choice and not an obligation. MCP mandates no interaction model, and implementors are free to use any pattern that suits them, so we can change the interface later and remain within the protocol.

**Decision 3: argument entry.** When the user picks a prompt, the client collects argument values and sends `prompts/get` with `name` and `arguments` in `params`. Arguments may be auto-completed through the MCP completion API. The sample omits `_meta`, whose required fields every real request MUST include.

```json
{
  "jsonrpc": "2.0",
  "id": 2,
  "method": "prompts/get",
  "params": {
    "name": "code_review",
    "arguments": {
      "code": "def hello():\n    print('world')"
    }
  }
}
```

**Decision 4: handle a second round.** The reply may not contain the finished prompt. Servers MAY answer `prompts/get` with an `InputRequiredResult` when additional input is needed first, following the multi round-trip requests mechanism. Our retry puts `inputResponses` in the request parameters, along with `requestState` whenever the server provided it.